A scheduling agent spends one Claude API call reformatting a date, another fetching a room by its code, and a third totaling the booked hours. Ordinary code in the application can perform each of these: a conversion, a lookup by key and a sum. Rewriting the loop that way leaves three fewer model calls to wait for. The practice is known as taking steps off the model that don't need it.